Salesforce in Claude, Salesforce's beta plugin for approved organizations on paid Claude plans, is set up in three ordered steps. First, a Salesforce admin requests access to the plugin. Second, a Claude admin enables it for the organization by choosing an installation preference and connecting the Salesforce MCP connector. Third, with the earlier steps complete, members of the organization can turn on the plugin and use it.